`anthropic_beta_external_storage`, the Anthropic Terraform provider's resource for a bucket in an organization's own cloud account, comes with a timing condition on Google Cloud. Access to a Google Cloud Storage bucket takes 10 minutes to work after it is granted. The delay matters because a create also activates the storage, and Anthropic checks the bucket during that activation.